**Custom request for the EFS project link in the Anthropic Python SDK**

A custom request, made with `client.post`, is how Python code reaches the beta endpoint that links an Amazon Bedrock project to an Enterprise Frontier Safeguards (EFS) user profile, because the SDK has no method for it. `cast_to=object` accompanies the path, `body` holds the project's ARN and application token, and `options` carries the beta header. The client needs an Organization Admin's credential.

```python
import os
import anthropic

client = anthropic.Anthropic()

profile_id = "uprof_011CZkZCu8hGbp5mYRQgUmz9"

link = client.post(
    f"/v1/user_profiles/{profile_id}/providers/aws/bedrock_workspaces",
    cast_to=object,
    body={
        "workspace_arn": "arn:aws:bedrock:us-east-1:123456789012:project/proj_abc123def456",
        "application_token": os.environ["APPLICATION_TOKEN"],
    },
    options={
        "headers": {"anthropic-beta": "user-profiles-bedrock-workspaces-2026-10-21"},
    },
)

print(link)
```